The Default Workspace is the one workspace that can't be given its own spend limit on Claude Models on Google Cloud (Anthropic managed); any other workspace can be restricted individually in the Claude Console. Organization-wide spend is controlled by a different setting. If that setting reads **No limit set**, you haven't set it and your usage tier has no cap, whereas on a capped tier the unset field shows the tier's cap. The setting is named **Monthly spend limit**.